**Q: Claude Code was keeping an eye on an artifact I published this morning, and by late afternoon it had quietly stopped. I didn't cancel anything. What happened?**

The watch most likely timed out. Claude Code 2.1.283 (September 25, 2026) changed artifact watching so that a watch armed automatically ends after 3.5 hours with no activity. "Armed automatically" means that the watch started without your requesting it.

The limit covers only those automatic watches; a watch that you asked for is not part of this change. To get the watch going again, either publish the artifact again or watch it again. Both actions re-arm it.